A logistics company wants its engineers to control how Claude behaves in the dispatchers' Slack channels through code, with no clicking through screens. The lead asks whether the company can use a programmatic interface for this, and whether it is stable enough to treat as finished.

The Claude Tag API is the interface that fits, and two conditions come with it. It is available only to Claude Enterprise organizations, so the logistics company needs a Claude Enterprise organization to use it. It is also in beta, and its beta header is `experimental-claude-tag-2026-10-21`.

If the company has Claude Enterprise, the engineers can call the Claude Tag API directly. They can also use the `anthropic_beta_claude_tag_*` resources in Anthropic's Terraform provider, which call that same API and manage Slack channel and workspace settings from configuration files.